Every night a script on Svetlana's build machine runs `claude -p` to tidy stale branches. The remote Model Context Protocol (MCP) server it calls asks "Delete these branches?" before acting, and the morning report shows that the question was never answered.

That question is MCP elicitation, which lets a server ask the person using Claude for input through a form or link during a tool call (specification version 2026-07-28). It needs a person. In Claude Code's non-interactive mode (`claude -p`) and in scheduled or unattended runs, nobody is there to answer. Requests shouldn't be expected in Cowork where it's separate from chat, either. To answer the question herself, Svetlana can use an interactive Claude Code session in the terminal, with the server added to Claude Code directly, where Claude shows forms and links.